To spare volunteers an extra needle stick, a physician at a community clinic wants to check eligibility using lab results already in their charts. He wonders what the trial protocol has to say about that.

The clinical trial protocol template in the anthropics/healthcare clinical-trial-protocol skill covers this case at the end of Section 8.2, Safety and Other Assessments. It applies when an individual's medical chart, or results of diagnostic tests performed as part of regular medical care, will be used for screening or as part of collecting trial data. In that case, Health Insurance Portability and Accountability Act (HIPAA) rules, other relevant federal or state laws, and local institutional requirements should be followed, as applicable. The protocol should also note which information is to be obtained through review of existing data, so he names the chart results he plans to use.